**Q: My plan is to put the Zoom SDK Key and Secret in my Flutter app and generate the session token on the device. That's the normal setup for Video SDK, right?**

No, it goes against what the Zoom plugin's Video SDK Flutter preflight runbook asks for. That runbook, from the partner-built Zoom plugin in anthropics/knowledge-work-plugins, says the Video SDK app credentials, meaning the SDK Key and Secret, are stored server-side. The session token is a JWT (JSON Web Token), and your backend generates it.

The same credentials step has a third item. Before the app joins a session, it must have resolved the session fields: `sessionName`, `userName` and the role type. If the join fails immediately, the runbook points to an invalid or expired token or a mismatch in session fields.